**Q: The restore steps for self-hosted Claude Managed Agents keep saying "old release" and "new release." We only have one. Do those steps apply to us?**

They apply. A database restore in self-hosted Claude Managed Agents doesn't require moving between releases. The wording fits the rollback case, where you go from an upgraded release back to the one that the backup came from. When you restore without changing releases, read both "old" and "new" as the release that you run. An instruction to download outputs while the new release is still running, for example, means doing it while your single release is still up.

Staying on one release doesn't soften the loss. Everything that clients have written since the backup started is still discarded.